**Clearing a project delete 409 caused by a computer-connected thread**

The Claude Compliance API's 409 "sessions attached to it that this API cannot delete" affects projects in the new projects experience. When a thread connected to the owner's computer is the cause, the owner can disconnect the computer from the thread in Claude, resolve the thread, or delete the thread. After that, resend `DELETE /v1/compliance/apps/projects/{project_id}`. In most cases the owner can delete the project in Claude instead, though that can also leave some sessions. If neither route works, contact your Anthropic representative and include the `request-id` response header.